Zeeg's voice agents, the AI phone agents that can be reviewed and tuned through the Zeeg plugin for Claude, begin each call with a disclosure, according to the plugin's listing in the Claude marketplace. The listing states: "Every voice agent call opens by telling the person that an AI is calling and that the call is recorded and transcribed."